Step 3 of the `handbook-updates` skill, in Anthropic's employment-legal plugin, is the cross-reference search. It tells Claude to search the employee handbook for three kinds of reference to the changed handbook section: other policies that cite it, such as "see the PTO policy for accrual rates"; defined terms that it uses or defines; and state supplements that modify it. For each one, Claude asks whether it still makes sense after the change and flags any that break.